# Design Note: Tracking Claude Retirements for a Multi-Cloud Research Project

**Context.** A research group runs a long comparative study on Claude models. Some runs go through Microsoft Foundry and others through Amazon Bedrock (`bedrock-runtime`).

**Constraint.** The study cannot assume that its models will stay available. Anthropic deprecates and retires models so that new releases have capacity, and it recognizes that researchers lose access as a result. It also lists forced migration for users and safety- and model welfare-related risks as downsides. Its long-term commitment to preserve model weights, and its hope of offering past models publicly again at some point, come with no stated date for renewed access.

**Decision 1: check dates directly.** Deprecation emails go to customers with active deployments on the Claude API. Cloud platform customers should check which retirement dates apply to them instead of relying on email, and this holds even for Microsoft Foundry, which Anthropic operates. The group will review the documentation regularly.

**Decision 2: keep one schedule per platform.** Foundry dates come from Anthropic's model deprecations page. Amazon Bedrock is partner-operated and sets its own schedule, as does Claude Models on Google Cloud (Google managed). Claude Sonnet 4.5 illustrates the gap: it was retired on Anthropic-operated platforms on November 30, 2026, yet is available as a deprecated model on `bedrock-runtime`.

**Decision 3: account for reliability.** A deprecated model is functional but no longer recommended, and it is likely to be less reliable than an active one. The group will move routine workloads to active models.